**I already know the QuickDesign caption presets. What can I adjust by flag?**

`quickdesign video subtitle` applies override flags on top of the chosen preset. For the text, `--language` sets the language, `--font` takes any Google Font name, `--font-size` sets the size, and `--font-weight` accepts normal, bold or black.

Colors come from `--color`, `--highlight-color`, `--stroke-color` and `--background-color`. The outline's thickness is `--stroke-width`, where 0 means no outline, and `--background-opacity` runs from 0.0 to 1.0.

Layout is handled by `--position` (top, center or bottom), by `--y-offset`, where a positive value moves captions down, and by `--words-per-line`. The `--no-animation` flag disables the bounce-in animation. The quickdesign skill in anthropics/claude-plugins-community warns against giving `--font` a name that is not a Google Font.